Reported litigation in a technology space, found through CourtListener/RECAP, Unified Patents or Lex Machina, is a reason to look harder for blocking patents but is not a patent hit. The same holds for competitor filings near the product, for IEEE, ETSI or 3GPP standards-essential declarations when the product touches a relevant standard, and for known non-practicing entity (NPE) targeting, like network-coding NPEs in Delaware or the Eastern or Western District of Texas. Labelled as signals and swept only if available and permitted by the user, these four supplementary checks are no substitute for a search under `fto-triage`, the freedom-to-operate skill in Anthropic's ip-legal plugin.